**Running Claude Models on Google Cloud (Anthropic managed). Do I have to fill in the Safety Case and Transcript storage setting, and can I split the two across buckets?**

Yes to the first, no to the second. Enterprise Frontier Safeguards (EFS, in beta) requires **Safety Case and Transcript storage** on Claude Models on Google Cloud (Anthropic managed), and also on Claude Platform on AWS. The setting is on the workspace's **Enterprise Frontier Safeguards** card and sets where Anthropic sends two things: Transcripts, which are readable copies of prompts and responses, and Safety Cases, which hold identifiers, details, and references to those Transcripts. Both go to the same bucket, and you can't choose one without the other. On Claude Platform the setting is optional.